Included credits, the monthly Claude API credits from a linked Claude Max, Ultra, or Team plan, are the first thing a Claude Console organization spends; purchased credits come after. Auto-reload ignores the included balance, however. It watches only purchased credits and reloads when that purchased balance reaches the threshold you set, even if included credits haven't run out.